An optional Continue with Claude page sits between Claude's request and Claude's approval page when people sign up from your connector (signing in with Claude is in beta). It holds a single button worded with one of the allowed phrases. You can leave the page out: on receiving `idp_hint=claude`, your authorization server may send the person directly to the approval page. If you build it, name your product on it, because a visitor might have come from a plugin, meaning a bundle of connectors and tools, that someone else published.